**Who is Airtree, and why does it come up in connection with Claude Cowork?**

Airtree is a venture capital firm that backs founders in Australia and New Zealand. It has $2 billion in funds under management and a portfolio of 130+ companies, among them Canva, Airwallex, and Linktree. The firm appears in one of Anthropic's customer Q&As, where Jackie Vullinghs, a Partner at Airtree, explained how the fund rolled out Claude Cowork across its teams and built it into shared firm infrastructure. Cowork is the product that gives Claude access to local files so that it can complete tasks autonomously. Anthropic notes that the conversation with Vullinghs was edited for length and clarity.